A trip planner built on Claude Opus 5.6 (`claude-opus-5-6`) has two screens. The desktop view has a "how I worked this out" panel beside each itinerary, and the phone widget shows the itinerary alone. The developer wants to choose per request whether reasoning text comes back.

The `display` field of the `thinking` parameter in the Claude API's Messages API controls this. It sets what each `thinking` content block in the response returns. With `"summarized"`, the block's `thinking` field holds a summary of the thinking. With `"omitted"`, that field is empty.

For the desktop panel, she sends:

```json
{"thinking": {"type": "adaptive", "display": "summarized"}}
```

For the widget, she changes the value to `"omitted"`. The field can be set with `type: "adaptive"`, where Claude determines when and how much to think, or with `type: "enabled"`, legacy manual extended thinking, on models that support that type.